**Detecting a data refresh between requests**

To learn whether data was refreshed between two Usage and Cost Analytics API calls, for example a report by project (beta) and its total, compare the timestamp found next to `data` in each response; a mismatch signals a refresh. The method fails within one paginated report, where results may shift from page to page while later pages keep the first page's value. The field is `data_refreshed_at`, named `dataRefreshedAt` in Java and PHP and `DataRefreshedAt` in C# and Go.